# How to enable dynamic workflows on a Claude Managed Agents agent in Python

Dynamic workflows let an agent in Claude Managed Agents (beta) write a program that runs many agents in phases. The server carries the program out in the background as a workflow run. These steps need Python SDK 1.13.0 or later and do not apply on Amazon Bedrock, where only the `coordinator` type is accepted.

**1. Set the `multiagent` block.** Use the type `multiagent_20261001` with `workflows` enabled. That type already enables workflows by default, but writing the member out is the recommended practice.

**2. Say in `system` when a run is wanted.** The agent decides to start a run based on its system prompt. Suitable triggers are tasks with many pieces, parallel work, and long jobs that should finish sooner.

**3. Create the agent.**

```python
agent = client.beta.agents.create(
    name="Contract Reviewer",
    model="claude-opus-5-6",
    system="You review contracts. When you're asked to review more than a few contracts, start a workflow run that reads them in parallel and combines the findings. Review one or two contracts yourself, without a run.",
    tools=[{"type": "agent_toolset_20260401",
            "default_config": {"permission_policy": {"type": "auto"}},
            "configs": [{"name": n, "enabled": False} for n in ("web_fetch", "web_search")]}],
    multiagent={"type": "multiagent_20261001", "workflows": {"type": "enabled"}},
)
```

This call leaves out `subagents` and `advisor`, so on create they take their defaults: `subagents` is enabled and `advisor` is disabled. The toolset uses the `auto` permission policy with `web_fetch` and `web_search` turned off.

**4. Give the session a budget.** Each agent in a run consumes tokens, so a session whose agent has workflows on should carry a budget. The amount is in cents, so "500" means $5.

**5. Watch the run.** Progress is followed by phases, and every thread of the run can be read.